**Code execution and file creation in the Claude apps**

Code execution and file creation is the capability that lets Claude run code inside a conversation and hand back finished files. A person describes a document in ordinary language, and Claude writes and runs the code that produces it. Four formats are supported: Excel spreadsheets (.xlsx), PowerPoint presentations (.pptx), Word documents (.docx) and PDF files. Each file can be downloaded directly from the conversation or saved directly to Google Drive.

The capability is meant for professional documents that would otherwise call for specialized software skills. Typical jobs include building a financial model in Excel with working formulas, running an advanced analysis on uploaded data, producing a report with charts and visualizations, and generating a presentation from an existing document.

All Claude users can use it. It is offered on the Free, Pro, Max, Ultra, Team and Enterprise plans, and it works on the web, in Claude Desktop and in Claude Mobile.

The work happens in a sandbox, meaning an isolated container that is separate from the user's own systems. That isolation has a limit when the sandbox has network access. In that case Claude could theoretically be tricked into sending data to external servers, either through prompt injection (an attack that slips hostile instructions into material Claude processes) or through other attacks. Disabling network access reduces the risk, because code in the sandbox then can't send data out. It doesn't close every path: connectors and artifacts can still send data.